**I assumed Claude Code's first-byte deadline switches off whenever something sits between me and Anthropic. We use an HTTPS proxy. Is it off for us?**

A proxy doesn't disable it. The first-byte deadline, which aborts a request when no response headers arrive, runs on the direct Anthropic API and on Claude Platform on AWS, including through an HTTPS proxy. A gateway is what changes things: the deadline doesn't run when `ANTHROPIC_BASE_URL` or `ANTHROPIC_AWS_BASE_URL` routes those connections through one.

Two connection types let you opt in. In a Claude apps gateway session, set `CLAUDE_STREAM_FIRST_BYTE_TIMEOUT_MS` to turn it on. On Amazon Bedrock, set `CLAUDE_ENABLE_BYTE_WATCHDOG_BEDROCK=1`. The deadline doesn't run on Google Cloud's Agent Platform or Microsoft Foundry.